**Q: If a customer's RFQ gives two conflicting values for the same requirement, I assume Claude for Manufacturing plays it safe and takes the tighter one. Correct?**

No. The customer-inquiry-intake skill in Anthropic's Claude for Manufacturing plugin, which reads incoming RFQs into an intake form, rules that out. Its instruction to Claude is: "Never silently resolve an ambiguity — not to the later value, not to the stricter one." The tighter number does not win by default, and neither does the more recent one. The conflict goes into the skill's ambiguous register, the list of requirements stated two different ways, with every value found, the source of each, and why the conflict matters. The skill treats such a conflict as something that needs a decision.